Archiving the Claude Code workspace affects everyone in a Claude Platform organization who signs in to Claude Code through Console billing: they can no longer sign in that way. Anthropic creates this workspace automatically the first time a member signs in to Claude Code with a Claude Console account. Like any workspace archive, the action can't be undone.